**Timeline: one account, two relationship stages, under /draft-response**

This illustration follows a hypothetical customer through the guidance in /draft-response, the reply-drafting skill of Anthropic's customer-support plugin (anthropics/knowledge-work-plugins).

**Month 1: a product question.** At 0-3 months the skill counts the customer as new. The reply is more formal and professional, supplies extra context without assuming knowledge, and proactively offers help and resources. For a product question, the skill says to lead with the direct answer, add relevant documentation links, and offer a connection to the right resource if one is needed.

**Month 2: a question with no known answer.** The customer is still new, so the register is unchanged. The skill's instruction here is to admit honestly that the answer is not known, commit to finding out, and give a timeline. Because that promise is the writer's own, it takes "I". The skill reserves "we" for team commitments.

**Month 5: a feature launch.** From 3+ months the customer is established. Messages become warm and collaborative, more direct, and free to mention shared history and earlier conversations, while showing awareness of the customer's goals. A launch is good news, a category that also covers milestones and recognition. The reply opens with the positive outcome, ties it to the customer's specific goals or use case, suggests next steps to capitalize on it, and expresses genuine enthusiasm.

**At every stage.** The skill's style rules apply throughout. Sentences use active voice ("We'll investigate" not "This will be investigated"), specific people are named when actions are assigned, the customer's terminology replaces internal jargon, and long responses are broken up with headers or bullets.